**Q: Should fee and gain/loss rules in Tres Finance be global, or split up somehow?**

That depends on the organization's cost basis mode, according to the tres-erp-rule-suggestions skill in the TRES Finance plugin.

In by_asset mode, where inventory is organized by asset class, these rules can be global (no conditions), per-asset or per-wallet-group. The right choice depends on how the chart of accounts is structured, and the skill tells Claude to ask the user.

In by_wallet mode, where inventory is organized by wallet, they are typically per-wallet. A `wallet` condition sets the three account fields:

`wallet=0x... → fee_account, gain_account, loss_account`